Looking for the history of who was given access to a member's own plugin in Claude Enterprise? Sharing changes made in claude.ai are logged on the Compliance API Activity Feed, but not under an event name that mentions plugins. Giving a share is recorded as `role_assignment_granted`, and withdrawing one is recorded as `role_assignment_revoked`.